Nadia, a project coordinator at a construction company, can pull files from a connector into Claude but can't send a finished report back through it. She assumes the connector is broken.

Claude organizations have a separate setting for each direction: one lets members send files to connectors, and the other lets members get files from connectors. Her administrator can see whether either changed by calling the Compliance API's `GET /v1/compliance/activities` and reading the `updates` array of `ClaudeOrganizationSettingsUpdated` activities. `connector_file_uploads_enabled` covers sending, and `connector_file_downloads_enabled` covers getting.

```json
{
  "type": "connector_file_uploads_enabled",
  "previous_value": true,
  "current_value": false
}
```

An entry like this one would match Nadia's symptom, since it shows sending turned off. For both types, `previous_value` and `current_value` are optional booleans that may be null.